After installing Anthropic's Bio-Research plugin, a bioinformatics technician expects to reach his team's genomics analyses stored in the cloud, but he has done nothing beyond the install. He wonders if a step is missing.

A step is missing if he wants the 10X Genomics server. The Bio-Research plugin has two optional MCP servers (data sources and tools) that require a separate binary download:

- 10X Genomics txg-mcp, under the placeholder `~~genomics platform`, provides cloud analysis data and workflows. Its releases are at https://github.com/10XGenomics/txg-mcp/releases.
- ToolUniverse, under `~~tool database`, provides AI tools for scientific discovery from Harvard MIMS. Its releases are at https://github.com/mims-harvard/ToolUniverse/releases.

For his purpose, the technician downloads the txg-mcp binary from its GitHub releases page. ToolUniverse is a separate optional download that he can skip if he doesn't need it.